The cloud sandbox in Claude Managed Agents (beta) is a secure sandbox managed by Anthropic. It comes with packages already installed and with network access. You select it through an environment, the configuration that says where sessions (running agent instances) execute. It is one of two choices for an environment, the other being a self-hosted sandbox on your own infrastructure.